A QA engineer runs `/list-agents` in Claude Code and notices that the folder paths he usually sees are gone, one row says `(unnamed session)`, and a closing note mentions withheld details. He fears Claude can no longer find those sessions.

This happens because his session is connected to Remote Control, the connection that links Claude Code sessions across machines. While connected, `/list-agents`, the command that shows which sessions Claude can reach, omits every local session's working directory and any session name it can't attribute to a person. A row that loses its name reads `(unnamed session)`. Whenever the output lists anything, it finishes with a note that details were withheld. Only the displayed output is trimmed: what Claude itself sees when looking for a session to message stays the same.